Two kinds of content did not carry over when Anthropic built Claude Design into Claude: chats and comments. Neither moves to Claude, and neither can be read any longer, according to Anthropic's changelog entry of December 14, 2026. The warning applies to the chats and comments from the site Anthropic closed that day, claude.ai/design.